An analyst who wants to know a dataset's shape, quality and patterns before analyzing it can ask for a comprehensive profile first. Anthropic's data plugin, published in the GitHub repository anthropics/knowledge-work-plugins, has a skill for this step. The user supplies the name of a table or uploads a file, and the skill produces the data profile. It is called explore-data and is run as follows:

```
/explore-data <table_name or file>
```